To track token consumption from the Claude add-ins for Excel, PowerPoint, Word, and Outlook in your own OpenTelemetry collector, look in the spans rather than waiting for a metrics feed. Claude for M365 does not export metrics to custom collectors, whether the setup is a Claude Enterprise organization or a direct-provider deployment, because its `office_agent.*` counters go only to Anthropic. Token usage is the one counter with a counterpart in the traces, and the span event that carries it is `office_agent.token.usage`.